**Q: New to MCP here. Are sampling messages text only, or can I put other kinds of things in them?**

They are not limited to text. Each piece of a Model Context Protocol (MCP) sampling message's content is a `SamplingMessageContentBlock`, a union of five types:

```ts
SamplingMessageContentBlock:
  | TextContent
  | ImageContent
  | AudioContent
  | ToolUseContent
  | ToolResultContent
```

The first three cover text, images and audio. `ToolUseContent` is the assistant's request to call a tool, and `ToolResultContent` is the result of that call, provided by the user back to the assistant. A `SamplingMessage` holds either one such block or an array of them. Since you are starting fresh, be aware that `SamplingMessageContentBlock` is deprecated as of protocol version 2026-07-28 (SEP-2577); it remains in the specification for at least twelve months.